**I was told the Capital Group plugin for Claude only deals with stocks. I work mostly on the bond side, so is it any use to me?**

It is not limited to stocks. According to Capital Group's listing in the Claude Marketplace, the plugin provides the firm's insights into fixed income as well as equities, markets and economies. It also brings in Capital Group's perspectives on portfolio construction, current events and emerging opportunities, so someone focused on bonds can ask about the firm's views on those subjects too. The material is Capital Group's own investment thinking, and using the plugin requires a Capital Group Capital Ideas Pro account.